**Briefing: the Circuit Diagram Maker plugin**

Circuit Diagram Maker is a plugin listed in the Claude marketplace at claude.com/marketplace/plugins/circuit-diagram-maker. It turns a description of an electrical circuit into a drawing. A user describes the circuit, and Claude draws its diagram.

*Range.* The listing gives a span that runs "from a battery with an LED to an Arduino with sensors."

*Output.* According to the listing, Claude draws three things: the parts, their values and the wires. It uses the usual symbols, and the result is a file to print.

*Components.* Two items are included with the plugin:

- **Pagespool for Schemdraw** connects to api.pagespool.com.
- **circuit-diagram-maker** is described as being for use when someone wants a circuit diagram, a schematic or a wiring diagram drawn.

*Example requests.* The description of the circuit-diagram-maker component names several cases. One is a battery with a switch and an LED. Another is resistors in series and in parallel. It also names circuits with an Arduino, an ESP32 or a Raspberry Pi.

*Warning.* The listing states the plugin's limit directly: "The drawing is not tested or checked for safety." A diagram from Circuit Diagram Maker is therefore a drawing of the described circuit, and receiving one does not mean that the circuit has passed any test or safety check.